**My server is connected to Claude Science with remote control. How do I point Claude at my data, and will it write into those directories?**

Name the folder in your request when you ask for an analysis, for example: "Plot the counts in /data/liver-rnaseq."

By default, Claude reads your data folders without changing them. It saves results in the folder you chose during remote control setup, which is `~/claude-science-work` if you pressed Enter at that question. Reports and exports stay in `~/claude-science`, and on a Linux machine, copies of finished files stay there as well.